**Our cluster has one address in front of several login nodes. What should I save as the host so I get back to my running task?**

Save the hostname of one specific machine. When the value in the **SSH host** field of a Claude Desktop SSH connection leads to several machines, such as a cluster's login nodes, a shared name can keep Desktop from reconnecting to a task that you left running. The task lives on one machine, and a single machine's hostname makes Desktop reconnect to that machine. Set this up before you start the task and disconnect: pick one login node and enter its own hostname in **SSH host** instead of the shared address.